**Q: The Filesystem Server works great with Claude Desktop and now I want more. Is there a catalog of other servers somewhere?**

There is: the MCP Registry at https://registry.modelcontextprotocol.io/. It lets you browse the Model Context Protocol (MCP) servers that have been published to it, so it's the place to look for servers beyond the Filesystem Server.

Each MCP server exposes tools that Claude can use to perform actions, with your approval. If nothing in the MCP Registry fits, you have other routes. You can build a custom MCP server tailored to your own workflows and integrations, or you can connect Claude to remote MCP servers for cloud-based tools and services.